Five points separated the best and worst results of one unchanged Claude configuration on a 20-case frontier-hard eval in a measured migration. It had been chosen after drawing 11 of 20, which put it a single point above the minimum acceptable score, the pre-registered quality floor. Fresh runs afterward returned 11, then 6, then 11. The spread shows that clearing the floor by one point at one repeat does not reliably establish a pass. The fresh runs that exposed it form the confirm stage of the model × effort cost search.